**One handler for every plugin `429`**

Retry code for the Plugins API in Claude Enterprise needs no separate branches for different kinds of throttling. Uploads can be refused because the organization has used up its content-scan rate. Uploads, served-version changes, and validations can be refused during a short spell with no spare capacity. Any request can be refused for exceeding a rate limit. All of these come back as `429`, and the client should pause for the time in `retry-after` before retrying.